An e-learning company reaches Claude through Claude Models on Google Cloud (Anthropic managed). Its infrastructure lead has created a bucket and an encryption key, and wants to tell the platform programmatically to use them for the encrypted copies of a project's prompts and responses.

Those copies belong to Enterprise Frontier Safeguards (EFS), which is Zero Data Retention for eligible organizations that use Claude's most capable models. EFS launched in beta on November 23, 2026, on Claude Platform, Claude Platform on AWS, and Claude Models on Google Cloud (Anthropic managed), so the company's platform is covered.

The tool for the job came a day later. The data controls API, added in beta on November 24, 2026, sets the Cloud Storage buckets and Cloud KMS keys that EFS uses for a project on Google Cloud's Agent Platform. Setting a key or bucket needs Anthropic's approval, which the rollout plan has to include.